`cma-server` is one of the two Helm charts that install self-hosted Claude Managed Agents on Kubernetes. It has two jobs: it applies the database schema, and it runs two servers behind a Kubernetes Service. Its resources live in a namespace that carries the same name, `cma-server`. The chart does not deploy PostgreSQL, and neither does its companion chart `cma-sandboxes`. The database remains external to both.